**Sealed data and readable data have separate destinations**

Data from Enterprise Frontier Safeguards (EFS), a Claude Platform beta, is routed by two settings on each workspace. Transcripts and Safety Cases are unsealed and readable by your team; their bucket is chosen under **Safety Case and Transcript storage** in the Claude Console, or `inference_data_privacy.transcripts_storage` in the Admin API. Sealed Safety Data follows **Sealed Safety Data storage**, which the API calls `inference_data_privacy.safeguards_storage`. Sharing one Google Cloud Storage bucket is allowed. Through the API, give `transcripts_storage` the type `external` and the same External Storage `id` (Anthropic's record of the bucket) in the request that sets `safeguards_storage`.